**Q: Is there fixed wording that introduces the questions in discernment-nudge?**

There is. Anthropic's discernment-nudge skill, in the anthropics/skills GitHub repository, requires the exact lead-in line "A few things worth a second look:" before the nudge, the two or three follow-up questions that Claude appends to a qualifying answer. The questions follow that line as plain bullets. The skill shows this example of the format:

```
A few things worth a second look:
- How do these CPL estimates compare to benchmarks in my specific vertical?
- Walk me through the reasoning behind the 70/30 split — what assumptions does it rest on?
```